**Q: The server in our rack has no cloud metadata service and no SPIFFE. Everyone recommends programmatic access for Claude Platform MCP tunnels, so how do I make it work here?**

You can't on that host as it stands. Programmatic access requires an OIDC identity provider on the machine, such as a cloud VM metadata server or SPIFFE, so that the setup component can authenticate through Workload Identity Federation. Without one, use the manual path:

1. Create the tunnel in the Claude Console and get the tunnel token there.
2. Generate a CA and a server certificate yourself.
3. Register the CA in the Console.

Besides Docker and Docker Compose, the manual flow requires `openssl` 1.1.1 or later on the host. MCP tunnels on Claude Platform are in research preview.